**Allowing Artifacts, Design, Slides and design systems in Claude Desktop on 3P**

An administrator deciding which artifact features to permit in Claude Desktop on 3P (third-party deployments) has a separate Capabilities key for each. Slides are allowed by `artifactsSlidesEnabled`, Design by `artifactsDesignEnabled`, Live Artifacts by `liveArtifactsEnabled`, and Artifacts by `artifactsEnabled`. Design systems have two similarly named keys: "Allow design systems" is `artifactsDesignSystemsEnabled`, while the setting called simply "Design systems" is `artifactsDesignSystemPlugins`. Every key in this group also works with the Admin Console.